**Q: How do I verify a number from Coefficient SuperAgent before I repeat it in a meeting?**

There are two ways to check. First, every answer from Coefficient SuperAgent, the Claude marketplace data agent for company business data, comes with an account of how it was produced: which source data was queried, and which filters and calculations were applied. Second, you can open the rows behind the answer in a data table that is both sortable and searchable, and check the numbers yourself. If a revenue figure looks off, for example, read the filters and calculations it used and then go through the underlying rows.